**Flash Cards: Exact Strings for Claude Models on Google Cloud (Google managed)**

Each card gives a string on the front and, on the back, what it does when you call Claude Models on Google Cloud (Google managed).

**`aiplatform.endpoints.predict`**
The permission that the calling identity needs. It arrives through an IAM role that includes it, and the identity must also have Google Cloud credentials.

**`roles/aiplatform.user`**
The ID of the Agent Platform User role, an example of a role that contains the permission above.

**`vertex-2023-10-16`**
One accepted value for `anthropic_version` in the body of a cURL request.

**`2026-10-21`**
An API version, and the other value that `anthropic_version` accepts in a cURL body.

**`VertexBackend`**
How the Anthropic Java SDK reaches this offering. It calls for two dependencies, written in Gradle as `implementation("com.anthropic:anthropic-java:3.27.0")` and `implementation("com.anthropic:anthropic-java-vertex:3.27.0")`. Maven uses the same group, artifacts and version.

**`vertex.WithGoogleAuth()`**
The Go SDK's entry point. Run `go get` twice, once for `github.com/anthropics/anthropic-sdk-go/v2` and once for `github.com/anthropics/anthropic-sdk-go/v2/vertex`.

**`Anthropic::VertexClient`**
The Ruby SDK's client, available after `bundle add anthropic` and `bundle add googleauth`.

**`Anthropic\Vertex\Client`**
The PHP SDK's client, installed with `composer require anthropic-ai/sdk google/auth`.

Three pairs are easy to confuse. The permission and the role both contain `aiplatform`, but only the role begins with `roles/`. Both version values contain a date, and only one of them has the `vertex-` prefix. Ruby's Google auth dependency is the single word `googleauth`, whereas PHP's is `google/auth` with a slash.